Answer one question, cite a URL or file path for each claim, and use just the tools for reading and searching: that is an appropriate scope for an inexpensive helper in a Claude Managed Agents (beta) multiagent session. The helper runs on its own configuration rather than the coordinator's, so the limits are written into its definition, as a tightly focused `system` prompt and a `tools` list trimmed to the job. An agent built this way on a smaller model such as Claude Haiku 5.5 is the narrow worker listed in the coordinator's roster.